mcp.eon.io is the address reached by the connector in a Claude marketplace plugin for multi-cloud backup, recovery, inventory, and onboarding. That connector is called Eon, and it comes bundled in the plugin of the same name. Anyone reading the Eon listing at claude.com/marketplace/plugins/eon finds it among the included components, marked "Connects to mcp.eon.io".